Launching a second product at `example.org` can mean a new callback address for an OAuth app that has used only `example.com` so far. Proving `example.org` is necessary, and the homepage must be on a proven domain too, but proof doesn't spare you the review. Because the address isn't local and shares no proven domain with the homepage or a registered URI, Sign in with Claude (beta) sends the live app back to Anthropic when you add this redirect URI. Organizations with invoiced billing need no review for changes.